In the title Claude Sonnet 3.7 System Card, "Sonnet" comes before the version, but the document's URL reverses that order: https://www.anthropic.com/claude-3-7-sonnet-system-card. The card covers Claude Sonnet 3.7 with performance and safety details. URLs of the system cards for Claude Sonnet 4.5, 4.6, 5 and 5.5 put `sonnet` ahead of the version, as in https://www.anthropic.com/claude-sonnet-4-6-system-card.